**Q: I maintain two installs of a Claude Enterprise MCP tunnel, one on Helm and one on Docker Compose, both behind a forward proxy. How many expected results should each verification checklist have?**

A: Three for Helm and two for Docker Compose.

On Helm, expect all of these:

1. Every pod shows `2/2` under `READY`.
2. The `relay authenticated` lines in the tunnel client's log list your route names. These lines show that Anthropic accepted the connect token.
3. No `at capacity` line appears in that log.

On Docker Compose, only items 2 and 3 apply, and you read them from `docker compose logs tunnel-client` in the deployment directory. The `READY` result belongs to the Helm check alone. For either install, a test with a tool call follows this check.